A hotel chain's housekeeping system was installed by a vendor. The box sits on the hotel's private network, but its name belongs to the vendor's domain. A developer is about to mark that name as permitted to resolve internally so a staffing agent can use it.

In self-hosted Claude Managed Agents, that setting is `mcp.private_hostnames`, which lets the server reach a Model Context Protocol (MCP) server, a source of agent tools, at a private address. A hostname belongs there only if you control its DNS records. Whoever controls them can point your server at other private addresses in your network, and here that party is the vendor.

The alternative is to add the box's IP address to `mcp.allowed_hostnames`, apply the change, and use the address in the agent's URL. The certificate must include the address, and the hotel must trust its other allowed MCP servers, which can redirect requests there.